**Q: Before I clone it, what does the Claude Customer Support Agent quickstart actually do beyond basic chat? I've built plenty of plain chat boxes already.**

The README for the Claude Customer Support Agent, in anthropics/claude-quickstarts, names six key features. Chat is powered by Anthropic's Claude model, and an Amazon Bedrock integration supplies contextual knowledge retrieval. The interface displays thinking and debug information in real time, and it visualizes knowledge base sources. It also detects the user's mood and redirects to an agent where appropriate. The sixth feature is the UI itself, which is built with shadcn/ui components and described as highly customizable.